Consider a company that uses a vendor's Claude API product for its own internal work and also serves Claude to its own customers. After Anthropic approves this end customer, the vendor must split the company's traffic in two. Requests outside internal use remain in the workspace with 30-day retention. Only the internal-use portion moves to the workspace with zero data retention (ZDR).